**My tunnel URL is public, uses HTTPS, and has a valid certificate, yet Inference hooks requests never reach my server. What am I missing?**

The tunnel itself is the problem. Reverse-tunnel hosts, meaning ngrok and similar tunnel services, are not supported as Inference hooks endpoints, because Anthropic's network policy blocks them. Meeting the HTTPS and certificate requirements doesn't change that.

Move the AI security server (the service that receives Anthropic's signed requests and returns allow or deny verdicts) to a domain you control. One workable arrangement is a TLS-terminating reverse proxy on your own host, exposing the server at a public `https://` URL. Your administrator then sets that URL as the endpoint. Inference hooks are limited to Claude Enterprise organizations.